**5-series IDs: `claude-opus-5`, `claude-sonnet-5` and their point releases**

`claude-opus-5`, `claude-opus-5-5` and `claude-opus-5-6` name Claude Opus 5, 5.5 and 5.6 on Claude Models on Google Cloud (Google managed). `claude-sonnet-5`, `claude-sonnet-5-5` and `claude-sonnet-5-6` do the same for Claude Sonnet 5, 5.5 and 5.6. `claude-haiku-5-5` names Claude Haiku 5.5. None of these seven Agent Platform API model IDs has a date suffix; each ends with its version number, written with a hyphen where the model name has a dot.